**Is there a way to find out when Claude Code actually picks up my CLAUDE.md and rules files? I assume it all happens once at startup.**

Use the `InstructionsLoaded` hook event, and expect it to fire after startup too. It fires whenever a `CLAUDE.md` or `.claude/rules/*.md` file is loaded into context. Eagerly loaded files trigger it at session start. Lazily loaded files trigger it later, for example when Claude accesses a subdirectory that contains a nested `CLAUDE.md`, or when conditional rules with `paths:` frontmatter match. On Claude Code v2.1.346 or later, the event also fires when Claude reads `AGENTS.md` directly. The hook is for observing these loads and can't block them.